**Redacted thinking blocks alongside thinking blocks**

A redacted thinking block is one of the two thinking-related block kinds that can appear in a Claude API response. Its counterpart is the thinking block. Both belong to responses that use thinking, and they are named as separate kinds. A developer listing the thinking content that an integration may receive from the Claude API needs an entry for each of them, rather than a single entry that covers only ordinary thinking blocks.